A sales enablement lead is documenting how her team's tools work. A company name alone says little about a business, so she asks how Claude finds out what sector her employer is in and how it is described.

In the Common Room plugin, part of Anthropic's knowledge-work-plugins repository, the my-company-context.md reference answers this with its second gathering step. Claude is told to look up the user's company in Common Room as an Organization. That lookup supplies three things: firmographics (descriptive data about a company), industry, and description. It follows the first step, fetching the `Me` object, which includes the user's company name and title. If what Common Room holds turns out to be sparse or looks stale, the reference has Claude move on to a web search.